**Q: I'm a first-year associate trying out CoCounsel Legal in Claude. What sorts of questions is its deep research skill good for?**

The `cocounsel-legal:deep-research` skill is for questions that can be answered from caselaw, statutes, regulations, administrative materials, secondary sources, Practical Law documents and Current Awareness materials, including JD Supra. It offers four examples. One is how courts have ruled on an issue, or what authority supports or challenges a position. Another is the elements or defenses of a claim, or the governing standard for an issue in a particular jurisdiction. A third is how a statute, regulation, or doctrine is being interpreted and applied. The last is the arguments on both sides of an unsettled question.